A farm co-op's developer, Grace, wants members to ask Claude for Desktop about active weather warnings in their state. She expects the state code to reach her C# code sometimes as `ks` and sometimes as `KS`.

The `GetAlerts` tool of the C# Model Context Protocol (MCP) quickstart weather server handles both. A tool is a function the LLM can call with user approval. This one queries the National Weather Service API path `/alerts/active/area/{state}` and uppercases the US state code with `state.ToUpperInvariant()`:

```csharp
[McpServerTool, Description("Get weather alerts for a US state code.")]
public static async Task<string> GetAlerts(
    HttpClient client,
    [Description("The US state code to get alerts for.")] string state)
{
    using var jsonDocument = await client.ReadJsonDocumentAsync($"/alerts/active/area/{state.ToUpperInvariant()}");
    // format and return the alerts
}
```

The client's `BaseAddress` is `https://api.weather.gov`, and `ReadJsonDocumentAsync` is the server's own `HttpClient` extension method that returns the parsed JSON. Either spelling requests `/alerts/active/area/KS`.